Millions of clinician hours saved annually is the figure one customer attaches to automating clinical documentation at scale. He credited Claude's suite of large language models (LLMs) with letting his company deliver the quality needed for that automation, and said it returns clinicians' focus to patient care. The claim, published on Anthropic's healthcare page, was made by Dhruv Parthasarathy, Chief Technology Officer of Commure.